The AWS CardDemo trial of Anthropic's code-modernization plugin for Claude Code, a COBOL-to-Java rewrite, saw five successive checks each find something new when comparing the old and new programs. The plugin's README draws a lesson from this: what ends such a loop is a person deciding which inputs are in scope. The plugin's `modernize-verify` command now reads that scope from the intent the user gave the front-door command, `modernize`.